**Q: A teammate picked a reply mode in Slack last month, before I set the channel up with the Claude Tag API. Is that choice gone now?**

Their choice still holds. A reply mode is the setting for how Claude takes part in a channel, and a mode that a person chose in Slack but that isn't stored continues to apply. The channel's JSON shows `null` for `reply_mode` because no mode is stored, yet Claude follows what your teammate picked.

The `null` may not last, either. A later read can return that mode in its place, so if `{"type": "mention_only"}` appears without any write from you, this can be the reason. The Claude Tag API is in beta and is open to Claude Enterprise organizations only.